An interior-design app lets customers upload room measurements, and an agent drafts furniture layouts from them. The developer is wiring up a "remove this project" button and had assumed that old agent conversations would disappear once the work ended.

In Claude Managed Agents (beta), they stay. A session is a running agent instance working on a task, and it is a stateful resource: its transcript persists until the developer deletes it. Removal is under the developer's control and is available at any time through the API. Two separate actions are involved, because sessions are deleted in one step and uploaded files in another. The button's handler should therefore delete the project's session and also delete each file that the app uploaded for it.